`MEETING_SUCCESS` has the value 0 among the meeting error codes of the Zoom Meeting SDK for Windows, and it needs no action. The Zoom plugin's troubleshooting guide, written for SDK v6.7.2.26830, describes the next three values as failures. Code 1, `MEETING_FAIL_NETWORK_ERR`, is a network error, and the advice is to check the internet connection. Code 2, `MEETING_FAIL_RECONNECT_ERR`, means reconnection failed, so the app should retry joining. Code 3, `MEETING_FAIL_MMR_ERR`, is a multi-media router error, for which the guide says to contact Zoom support.